An analytics lead tells Marcus, the company's product counsel, that names were stripped from the data set, so nothing needs reviewing. Marcus wants to know whether that settles it. Under the use-case-triage skill in Anthropic's privacy-legal plugin (part of the claude-for-legal repository), it does not. The skill decides whether an activity needs a Privacy Impact Assessment or can go ahead, and it says that "It's anonymized" doesn't automatically mean PROCEED, its go-ahead classification. It instructs Claude to ask two things: how the data is anonymized, and whether re-identification is realistically possible given the data set. The label alone answers neither question, and the skill adds that pseudonymized data still counts as personal data under GDPR. Marcus would run `/privacy-legal:use-case-triage` with a description of the activity, supply the analyst's method when asked, and then review the draft classification as the lawyer who decides.